**Q: Ran the same NCR twice. Duplicate rows? And what if I close one the register never saw?**

There are no duplicates. The `ncr-writeup` skill in Claude for Manufacturing keeps a Quality Register of nonconformance reports (NCRs), with each row keyed `<site>_<ncr_ref>`. A second write-up of the same NCR overwrites its row by that key, following the rule "One NCR, one row," and the 8D fields that the `root-cause-capa` skill already wrote on the row are kept.

A request to close an NCR that has no register row closes nothing. The skill replies that the NCR is not in the register. The register only knows NCRs that were run through this plugin, so it is not the plant's full quality library.